The `rbac_groups` resource of the Claude Admin API represents the groups of a Claude Enterprise (claude.ai) organization and has five endpoints:

```text
GET    /v1/organizations/rbac_groups
GET    /v1/organizations/rbac_groups/{rbac_group_id}
POST   /v1/organizations/rbac_groups
POST   /v1/organizations/rbac_groups/{rbac_group_id}
DELETE /v1/organizations/rbac_groups/{rbac_group_id}
```

Both `GET` endpoints read groups and the custom roles attached to each. A `POST` to the collection creates a group, a `POST` to one group's path renames it, and `DELETE` deletes it. The attachments between custom roles and groups are visible here but cannot be changed through the API.